**Close is not enough for the audience check**

Near matches don't count when Claude Platform's Workload Identity Federation verifies whom a JWT was issued for. The token has to carry precisely the value that the federation rule expects. Where the token holds a list, a single exactly matching element satisfies the check, and the other elements need not match. To troubleshoot, decode the JWT and compare its `aud` claim with the rule's `audience` setting.